# Troubleshooting: checking an `AnthropicFoundry` client's configuration

**Situation:** a TypeScript program uses the Anthropic SDK for Microsoft Foundry (`@anthropic-ai/foundry-sdk`) to reach Claude via Microsoft Azure AI Foundry, and its client setup is in doubt. Compare the code with the checks below.

**Check the resource name, whichever credential is in use.** The `resource` option of the `AnthropicFoundry` constructor takes your Foundry resource's name. It is passed with an API key and with an Azure AD token provider alike. If the code still reads `resource: 'example-resource'`, the sample value was never replaced.

**With an API key, check the variable name.** The default for the `apiKey` option is `process.env.ANTHROPIC_FOUNDRY_API_KEY`. Code that relies on the default needs the key stored in an environment variable spelled exactly `ANTHROPIC_FOUNDRY_API_KEY`.

**With Azure AD (Microsoft Entra) authentication, check where the helpers come from.** The two helpers that build the token provider are imported from `@azure/identity`, a separate package from the Foundry SDK:

```ts
import { getBearerTokenProvider, DefaultAzureCredential } from '@azure/identity';
```

**With Azure AD authentication, check the scope and the argument order.** The token scope is `https://ai.azure.com/.default`. It goes second in the call to `getBearerTokenProvider`, after the credential:

```ts
const credential = new DefaultAzureCredential();
const scope = 'https://ai.azure.com/.default';
const azureADTokenProvider = getBearerTokenProvider(credential, scope);
```

Confirm that the string includes the trailing `/.default`, and that the resulting `azureADTokenProvider` is passed to the `AnthropicFoundry` constructor next to `resource`.